A museum's digital coordinator, Hannah, uses Claude to draft exhibit summaries. The drafts are uneven, and she wonders whether the wording of her instructions matters enough to spend time on.

Anthropic says it does: prompt quality plays a significant role in how successful a model's responses are for a given task. A prompt is the text given to the model, and the Anthropic Console provides tools to write, evaluate and optimize prompts more efficiently.

For writing, Hannah can use the Workbench, an interactive environment for testing API calls, or describe her goal and have Claude generate a prompt. For evaluating, the Console offers automatic test case generation and side-by-side output comparison. For optimizing, it can automatically refine a prompt using advanced prompt engineering techniques.